**Q: So I have an awkward job: from one PDF I need scattered pages like 1, 3 to 5, 8 and everything from 10 on, and separately I need to stitch bits of three different PDFs together. Can one tool handle both?**

qpdf covers both through its `--pages` option, according to the pdf skill's REFERENCE.md in Anthropic's anthropics/skills repository. For a complex range from one file, it lists the pages and ranges separated by commas, as `1,3-5,8,10-end`. For a merge, it begins with `--empty` and follows each file name with the pages to take from it. In both commands, `--` comes before the output file name.

```bash
qpdf input.pdf --pages input.pdf 1,3-5,8,10-end -- extracted.pdf

qpdf --empty --pages doc1.pdf 1-3 doc2.pdf 5-7 doc3.pdf 2,4 -- combined.pdf
```